**Q: Will Claude skip the diagrams and tables if I send it an equipment datasheet as a PDF?**

It won't be limited to the paragraphs. PDF support on Claude Platform lets you send a PDF so that Claude can read four kinds of content in it: text, pictures, charts and tables.

For a datasheet, that means you can ask about a value in the specifications table, the trend in a performance chart or what a product picture shows, along with the written description. Send the PDF itself. A text-only extraction made beforehand would remove the pictures and charts that Claude could otherwise have read.